**Quick-reference card: Docker Compose redeploy of an older release**

Use this card for self-hosted Claude Managed Agents after clients and your own workers are stopped and both `.env` files hold `CMA_SANDBOX_WORKSPACE_KEEP=0`, which turns off the cleanup of idle sessions' `/workspace` files.

**1. Clean the terminal.** Compose hands the three `ANTHROPIC_` variables to the server for model calls, and an exported `CMA_SANDBOX_WORKSPACE_KEEP` wins over the `0` in `.env`.

```bash
unset ANTHROPIC_BASE_URL ANTHROPIC_API_KEY ANTHROPIC_AUTH_TOKEN
unset CMA_SANDBOX_WORKSPACE_KEEP
```

**2. Describe the stack.** If it uses extra Compose files, name all of them in `COMPOSE_FILE`. The list includes `docker-compose.yml` and any `docker-compose.override.yml`. Export a custom project name as `COMPOSE_PROJECT_NAME`.

```bash
export COMPOSE_FILE=docker-compose.yml:docker-compose.egress.yml
```

**3. Pause.** Look up `CMA_SANDBOX_MAX_IDLE` in the new `.env` and wait 1 minute beyond it, which is 2 minutes in total by default. Idle sandboxes save their memory store files during this time.

**4. Stop, from the new Compose directory.** Sandboxes go first, then everything else.

```bash
docker compose stop sandbox
docker compose down
```

**5. Start, from the old Compose directory.** The command returns once the server is ready.

```bash
docker compose up --build -d
```

**6. On failure.** Run `docker compose logs`. The text `cannot downgrade` means that the redeploy ends here and a database backup has to be restored.